The review-issue command in anthropics/claude-cookbooks gives Claude short instructions for two GitHub issue types that may end in closure. For Spam/Noise, meaning gibberish, test posts, off-topic content or malicious intent, Claude recommends closing without comment and flags any security concerns. For a Duplicate, an issue that already exists or has been addressed, Claude references the original issue or pull request and closes the issue as a duplicate if appropriate.